**Q: Our company reaches Claude through a cloud provider. Can we still edit a telemetry destination, or is that limited to api.anthropic.com?**

You aren't limited to `api.anthropic.com`. A telemetry destination is an OTLP/HTTP endpoint that receives your organization's OpenTelemetry spans, and the Claude API's beta Update a Telemetry Destination operation (POST `/v1/organizations/telemetry_destinations/{destination_id}`) is reachable in three ways. The base URL and the authentication differ for each:

- **Direct Claude API:** `https://api.anthropic.com`, with an Anthropic API key as a Bearer token.
- **Claude Platform on AWS:** `https://aws-external-anthropic.$AWS_REGION.api.aws`, with AWS SigV4 signing.
- **Google Cloud (Anthropic managed):** a URL under your project on `https://claude.googleapis.com`, with a Google access token from Application Default Credentials.

Whichever route you take, the JSON body must contain at least one field to change.